**Can a sandbox send data to an arbitrary address with the internet blocked?**

It can if the cluster's pings slip past network policies. Code running in a self-hosted Claude Managed Agents sandbox is then able to transmit data inside a ping to whatever address it picks, and choosing a stricter `egress.mode` in `cma-values.yaml` doesn't change that. The cause lies in certain Kubernetes network plugins that let pings bypass policy. One known case is kube-router in k3s.